**Comparing the four rubric folders in anthropics/k12-teacher-skills**

The `evals` directory of the GitHub repository anthropics/k12-teacher-skills has one rubric folder for each of the repository's four teacher skills. The folders differ in how many files they hold and in what those files score.

| Folder | Files | What is scored |
| --- | --- | --- |
| `k12-lesson-plan-creation/rubrics/` | `shared.csv`, `math.csv`, `ela.csv`, `science.csv`, `social_studies.csv` | Lesson plans |
| `k12-lesson-differentiation/rubrics/` | `differentiation.csv`, `clarifying_question.csv` | Tiered differentiation, and the model's clarification behavior |
| `k12-lesson-prep/rubrics/` | `internalization.csv` | The prep conversation and the teacher-only prep note |
| `k12-check-for-understanding/rubrics/` | `math.csv` | Item quality, misconception-based distractors and the teacher guide |

The lesson-plan folder is used in layers. Its `shared.csv` carries the core criteria for all lessons and is applied first. The file for the lesson's subject extends that shared set and is added on top, so a 7th grade ELA lesson is scored against `shared.csv` together with `ela.csv`.

The name `math.csv` appears in two folders. In the lesson-plan folder it is the subject-specific rubric for math lessons, while in the check-for-understanding folder it scores check-for-understanding outputs.

All of the files share one layout. Every rubric is a CSV with six fields: `ID`, a unique identifier such as `P1` or `R3`; `Bucket`, the top-level category; `Criterion`, a short name; `What pass requires`, the specific and scoreable condition that counts as a pass; `Notes`, which gives rationale or design notes; and `Conditional`, which, when filled in, limits the criterion to cases where the stated condition is met.